Whenever Priya, a product marketing manager, presents a market estimate, someone asks how a figure was calculated, and her slides, spreadsheet and notes never quite agree because she made them on different days.

Claude Cowork produces the pieces together. Given a market sizing task, Claude researches the market, applies the TAM/SAM/SOM sizing framework and generates three coordinated deliverables. In an example run on North American enterprise project management software, the files were:

1. `Enterprise_PM_Market_Sizing.pptx`, the presentation with results: TAM of $12.4B (2024) growing 11.2% annually, SAM of $4.8B for the enterprise segment, and SOM of $720M.
2. `PM_Market_Calculations.xlsx`, holding all calculations with methodology.
3. `Market_Sizing_Sources.md`, citing all data points.

Priya presents from the deck, opens the workbook when asked about the math, and points to the Markdown file for sources.